**Pinging on a timer, or just letting traffic do it?**

A cinema chain's ticket assistant starts every request with the same long block of showtimes and seating rules. On Friday evenings a customer message arrives every few seconds. The developer wants to stop paying to process that block from scratch and wonders whether keeping it stored needs some paid renewal.

Prompt caching on Claude Platform reuses a cached prompt prefix from a recent request, which reduces processing time and cost. A prefix is the opening part of the prompt, so the unchanging showtimes and rules belong at the start.

The default cache lifetime is 5 minutes, and each use of the cached content refreshes it at no extra cost. With requests seconds apart, ordinary Friday traffic keeps renewing the lifetime. Only a gap of more than 5 minutes without a use lets the cached content lapse.